**Q: What's the smallest Agent Skill I can build for Claude, and how do I extend it later?**

One file is enough: `SKILL.md`, with YAML frontmatter holding `name` and `description` between `---` lines, followed by a markdown body of instructions. As the Skill grows, bundle extra files and refer to them by relative path:

```markdown
---
name: pdf-processing
description: Extracts text and tables from PDF files, fills forms, and merges documents. Use when working with PDF files or when the user mentions PDFs, forms, or document extraction.
---

## Overview
If you need to fill out a PDF form, read ./forms.md and follow its instructions.
```

If this file is `pdf/SKILL.md`, the path `./forms.md` refers to `pdf/forms.md`. Claude loads that file only when it is needed.